Reaching an undocumented endpoint from Ruby does not mean giving up the authentication and retry handling that the Anthropic Ruby SDK provides for the Claude API. The client can issue the call itself when given `method:`, `path:`, `query:`, `headers:` and `body:`. With a client stored in the variable `anthropic`, the call for this purpose is `anthropic.request`.

```ruby
anthropic = Anthropic::Client.new
response = anthropic.request(method: :post, path: '/undocumented/endpoint', query: {"dog": "woof"}, headers: {"useful-header": "interesting-value"}, body: {"hello": "world"})
```